**Planning production hosting for a Claude Code gateway**

A platform team looking for a Helm chart to install Anthropic's self-hosted gateway for Claude Code won't find one, because none is available; a standard stateless Deployment is how it runs. Production can go on Kubernetes or on Cloud Run. For the operating system, Linux is the deployment target, a Mac suits local development and nothing beyond it, and a Windows server is unsupported. These hosting rules apply to the server side of the Claude apps gateway.